**Who decides how many items an MCP list response holds**

A Model Context Protocol (MCP) client that counts on every page of a list containing the same set number of items is breaking a rule of specification version 2026-07-28. The choice of how many results go into each page belongs to the server. This quantity is the page size, and assuming that it is fixed is something MCP clients MUST NOT do.